**Q: I fixed a config value by hand and a few hours later it was gone. What happened?**

Most likely your deployment automation put it back. The `incident-investigate` checklist in Anthropic's claude-tag-oncall plugin says that a hand-applied config change that vanishes within hours usually means the automation re-applied its template over it. It lists this trap as "Automation undoes manual fixes". The durable fix has to land in the template itself, because a manual change only buys time until the next apply.